Whatever a Java tool computes, the lambda inside a `BetaRunnableTool` does not hand back a bare `String` or `double`. In the Claude API Java SDK's beta tool runner, which executes tools on Claude's request, the lambda yields a content object for the tool result. Plain text is wrapped as it is, while a number such as `input.a + input.b` is first converted with `String.valueOf`. The wrapping call is `BetaToolResultBlockParam.Content.ofString`, from `com.anthropic.models.beta.messages.BetaToolResultBlockParam`.

```java
// Text result
input -> BetaToolResultBlockParam.Content.ofString("20°C, Sunny")

// Numeric result, converted first
input -> BetaToolResultBlockParam.Content.ofString(String.valueOf(input.a + input.b))
```